CREparser Deal Review includes lease abstraction among its functions. For that reason, its Claude marketplace listing says that CREparser Lease Abstraction is not needed alongside it. The plugin reviews leases together with rent rolls, T12 operating statements, offering memoranda and loans, for screening and due diligence on commercial real estate deals, and its deal-review component abstracts both leases and loan agreements.